Vanta's switch to Claude took less than a week, according to Iccha Sethi, VP of Engineering at the trust management company. That period covered the whole process, from evaluation and testing through implementation, and Sethi called the transition seamless. The Vanta case study also reports that, with Claude, the company accelerated its implementation timeframe from weeks to just a few days.